The Privacy permission on a custom role decides how much access a Claude Enterprise member has to the control that keeps model processing within the United States. At "Can view", the member sees the control without being able to change it, while "Can manage" allows changes. Primary Owners and Owners can also make changes. The control is the US-only inference setting, which exists on usage-based Enterprise plans.